**`remaining` equals `total` minus tracked spend**

`remaining` is computed by the client when its own code compacts (summarizes or rewrites) the history of a loop that has a task budget. Keep a running figure for tokens spent before compaction and subtract it from `total`. This Python dictionary is passed as `output_config` on a Claude API request with the beta `task-budgets-2026-03-13`:

```python
tokens_spent_so_far = 45000

output_config = {
    "effort": "high",
    "task_budget": {
        "type": "tokens",
        "total": 128000,
        "remaining": 128000 - tokens_spent_so_far,
    },
}
```

The countdown resumes from 83,000.